**Q: Some of my eval runs log `Agent type 'my-plugin:code-reviewer' not found. Available agents: ...`. The agent works fine in normal Claude Code sessions. Did I name it wrong?**

Check which runs show it. By default `claude plugin eval` runs each case with your plugin and without it, and the runs without it are the no-plugin baseline. When Claude dispatches one of your plugin's agents in a baseline run, the Agent tool call fails with exactly that error. The list after `Available agents:` names only agents that exist without the plugin, such as the built-in subagents. In the baseline, this error is expected.

In runs with the plugin loaded, Claude can dispatch the agent by its namespaced name: `my-plugin:code-reviewer` for the `code-reviewer` agent in a plugin named `my-plugin`. Passing `--ablation none` skips the baseline runs.